**Does ordering inside a continue request matter? I batch several new messages and tack finished async output onto the last one.**

It matters on a Claude Messages API message thread, and the last message is the wrong spot. A late result, meaning output delivered afterward for an earlier async tool call, is sent on a continue request (any request after the one that created the thread) like other new content, but it has a fixed position: the request's first message, ahead of any text in that message.

Placed anywhere else in `messages`, it can cause a 404 error or the `unexpected tool_use_id` error. Correct placement doesn't rule out a 404 `thread_not_found`, so keep handling that error as well.